The outcome of a skill's security scan is one of five values in the Claude Compliance API feed at `GET /v1/compliance/activities`: `"fail"`, `"pass"`, `"unknown"`, `"unspecified"` or `"warn"`. That value sits in the `verdict` field, which is required, next to a `scan_id` string that is also required. Both belong to the activity written once a scan completes, whose type is `claude_skill_security_scan_completed`. Scans of skills that work as plugins are logged as `claude_plugin_security_scan_completed` rather than under this type.